A calendar connector links a user's calendar to Claude, Anthropic's AI assistant; connectors are the way a user's tools get connected to Claude. After the calendar is connected, the user can ask Claude to look through it and identify tasks that Claude could support. The request depends on that connection being set up first.